A support reply can show who is doing what through its wording. "We'll investigate" is preferred to the passive "This will be investigated". A personal commitment takes "I", a team commitment takes "we", and an assigned action names the specific person. The customer's own terms replace internal jargon, and headers or bullets divide a long message. These practices appear on the "DO" list of `/draft-response`, the skill that drafts customer replies in Anthropic's customer-support plugin.